A national team coach is sorting a stack of problems about games, graphs and inequalities, and wants to tag each with a technique worth trying. The olympiad-specific moves in solver_heuristics.md, part of Anthropic's math-olympiad plugin, give him a set of tags.

For a process such as a game, transformation or iteration, find the invariant: the preserved quantity, such as parity, a sum, or a product modulo something. Taking an extremal object (the largest, smallest or leftmost) helps because extremal choices often have extra properties that generic ones lack. Double counting means counting one thing two ways, such as incidences, edges or sums over pairs. Coloring asks whether a 2-coloring turns the claim into a parity statement. For inequalities, smoothing or adjusting means moving two variables closer together or further apart, seeing whether the expression increases or decreases, and extremizing.